It is Mei's first week as an office coordinator, and she sees teammates getting help from Claude in Slack. She has been hunting for a form or a command list and wonders whether newcomers are allowed to use it.

What she is seeing is Claude Tag, Claude working inside her team's Slack channels, and anyone in the channel can start it. To begin a working session, she types `@Claude` in a Slack message and states the need in that same message. The need can be a question to answer, a task to run, or a problem to dig into.

```
@Claude where are we on the office move? Pull together what's still open from this channel.
```

That single message is the whole move. The mention and the request go together, and Mei can describe the problem as she would to a colleague.